**Keeping PR and issue discussions uncluttered**

To stop pull request and issue threads from filling up with bot messages, Claude's responses on GitHub can be confined to one place. Interim progress reports and the eventual result all land in the same comment, which is edited over time and carries checkboxes that track the tasks. A user who expects a fresh comment for each step is seeing intended behavior: this is how Claude is set up in Claude Code Action (`anthropics/claude-code-action`).